A quick codebase question or related task can come up while a developer is midway through a Claude Code session. Anthropic saw early users handle this by pressing the left arrow, starting the side task, and arrowing right back into what they had been doing, with the answer showing in peek once it arrived. This movement between sessions happens through agent view, introduced in May 2026.